Before writing any scripts, a developer on a chess-coaching site lists the libraries she would like for turning game records into annotated study sheets. The scripts will ship inside a reusable package that Claude runs through the Claude API.

That package is a custom Agent Skill, and on the Claude API it can depend only on pre-configured packages. Skills used through the Messages API run in the code execution tool's container, and the code execution tool documentation holds the list of available packages. She checks each library on her list against it. Anything absent cannot be added later, because installing new packages during execution is not possible on the Claude API, and the Skill has no internet access either. For a missing library, she picks a listed alternative or writes the logic into a script bundled with the Skill.